**The admin link keeps opening my own account page**

Priya, a team lead in a records office, was asked to help look after her group's Claude access. Her manager sent her a link to the admin pages, but each time she opens it she lands on her personal account page. She suspects that the link is broken.

The redirect is expected behavior in Claude for Government. Members reach the organization admin portal when their role in the organization is **Owner** or **Primary Owner**. Anyone who holds the standard **User** role is redirected to their personal account page instead, which is what Priya sees.

To get into the portal as a member of this organization, she needs one of the two owner roles. Roles are changed on the portal's Users page, so she should ask someone who can already open the portal.